Lena runs a small translation agency and keeps a document of prompts she has rewritten many times for summarizing client briefs. Every new kind of job means starting from a blank page and guessing at the wording. Anthropic's Prompt Generator tool was made for this need. It was introduced on May 10, 2024, to help users create high-quality prompts tailored to specific tasks, as recorded in the evaluation output of the Claude Cookbook's retrieval augmented generation guide from July 2, 2024.

A prompt is the text of instructions given to Claude. Since the tool's purpose was customizing that text to a particular task, Lena can turn to it for one job at a time, such as summarizing a brief, in place of drafting each prompt by trial and error.